The Zoom Marketplace portal at marketplace.zoom.us is where the Zoom plugin's webhooks reference, in Anthropic's knowledge-work-plugins repository, tells you to configure a webhook subscription when setting one up. It gives five steps. Open your app in Marketplace. Navigate to Feature → Event Subscriptions. Add a subscription name and an endpoint URL. Select the events to subscribe to. Save and activate.